**Q: My MCP server has no auth at all. Does that rule out offering events?**

It rules out one of the three delivery modes. SEP-3415, the MCP Events extension proposal created 2026-10-05, allows an unauthenticated server to offer poll delivery (`events/poll`, request/response) and push delivery (`events/stream`, a long-lived request that delivers events as notifications). It can't offer webhook delivery (`events/subscribe`, where the server POSTs signed events to a callback URL), because webhook requires an authenticated principal. As for who may subscribe, an unauthenticated server applies whatever server-side policy it chooses, and that includes accepting all subscriptions.